Releases at a software company keep stalling while engineers write API reference pages by hand. A developer-experience manager wants automation that stays accurate. Anthropic's "Building Effective AI Agents" guide gives a hypothetical API documentation creator built on the evaluator-optimizer pattern, where one AI generates and another evaluates in cycles. The team submits its API codebase. A generator agent analyzes it and drafts documentation covering endpoint descriptions, parameters, examples and authentication requirements. A technical evaluator agent validates the draft against the actual code implementation, checking parameter types, endpoint coverage and example correctness. The generator incorporates the feedback and keeps improving the documentation until all criteria are met, and the final version is automatically published to the developer portal. The guide says this process typically runs 2-4 cycles.